Keeping personal messages, emails with attachments and company-domain mail out of a bulk deletion depends on saying so up front. A user lists those as off limits, then separately lists the targets, which might be SaaS marketing, retailer promotions, newsletters left unopened for 3+ months, and stale automated notices like shipping updates for delivered packages or reminders for past calendar events. Asking for results grouped by sender makes review possible before anything is removed. Together, these instructions form the cleanup prompt given to Claude in Chrome for a Gmail inbox.